To test a school-newsletter assistant that reuses the principal's style notes from earlier weeks, a developer wants to script a mock conversation but doesn't know the order of turns to expect.

The assistant uses the Claude API memory tool, `{"type": "memory_20250818", "name": "memory"}`. On Claude 4 and later models, such as `claude-sonnet-5-6`, a typical interaction has six steps:

1. The user makes a request, such as drafting this week's issue.
2. Claude sends a `tool_use` block with the `view` command on `/memories`.
3. The application returns the directory listing in a `tool_result` block.
4. Claude calls `view` on the files that are relevant.
5. The application returns their contents, again as a `tool_result`.
6. Claude uses that memory to respond.

Steps 3 and 5 belong to the application because the tool is client-side, so those are the replies that the mock supplies.